# How to Supervise a Project-Wide Refactor in Claude Code

Claude Code is Anthropic's agentic coding tool. It understands your codebase, edits your files, runs commands and integrates with the developer tools you already use, so that work gets done faster. These steps cover a refactor that touches many files.

1. **Decide how hands-on to be.** Claude Code has permission modes, which are settings for how much it checks with you before acting. It can ask you before it runs commands or makes changes. It can also run in auto mode, in which a background safety check screens most actions instead of Claude Code asking you. Both approaches leave you in control.

2. **State the goal clearly.** For example:

   ```text
   Rename calculateTotal to calculateOrderTotal and update every file that references it.
   ```

   Claude Code can edit across the whole project, so it handles both the function and the files that refer to it.

3. **Have it run the build and tests.** Claude Code can execute your build script, run your test suite and install packages from the terminal. It reads what those commands print and chooses its next step from that output, so a failing test can inform what it does next.

4. **Review as it goes.** Like any tool, Claude Code is not perfect. Watch for three kinds of error: a misreading of what you meant, a newly introduced bug, and a solution that is more elaborate than the problem requires. Staying in the loop lets you catch these early. If you asked only for a rename and see the function being restructured, say so at that point.